A response file at `review-responses/<case_id>.json` (the Amazon S3 path) can be replaced, but only for a limited time. In Enterprise Frontier Safeguards (beta), this file gives Anthropic your findings on a Safety Case, a request to investigate a set of messages. You can overwrite it while the Safety Case is open and Anthropic hasn't yet read a valid version. The first valid response that Anthropic reads is the one it counts. Anthropic then closes the Safety Case and ignores files written later.